Who starts the exchange, the support ticket system or your own code? That question separates the two ways of fitting a Claude-based ticket routing script into the overall architecture for routing tickets. If the ticket system makes the first move by sending a webhook event to your routing service, the integration is called push-based. If your code makes it, collecting the newest tickets at scheduled times, the integration is called pull-based. Bringing Claude's classification into a larger support workflow requires choosing between them.